**Following a network request through Anthropic Sandbox Runtime**

Anthropic Sandbox Runtime (`srt`) isolates the network because a process without that isolation could escape the sandbox and gain unrestricted network access. The project treats filesystem isolation as equally required, since without it a compromised process could exfiltrate SSH keys or other sensitive files. The stages below cover the network half.

**Stage 1: the direct route is closed.** On Linux, the sandboxed process has its network namespace removed entirely. On macOS, the Seatbelt profile (the generated sandbox rule set) allows communication only to one localhost port. On Windows, a machine-wide Windows Filtering Platform (WFP) filter set blocks outbound connections from processes running as the `srt-sandbox` account.

**Stage 2: the request reaches the host proxies.** Linux carries it over Unix domain sockets that are bind-mounted into the sandbox. macOS sends it to the permitted port, where the proxies listen. Windows exempts loopback to the proxy port range, and the proxies listen inside that range.

**Stage 3: a proxy mediates it.** HTTP/HTTPS goes to an HTTP proxy, and other TCP traffic goes to a SOCKS5 proxy.

**Stage 4: the domain lists are enforced.** The proxies apply the user's allowlists and denylists. The default denies all network access, so a domain must be explicitly allowed, and an empty `allowedDomains` list means no network access at all.

**Windows warning.** The WFP filters do not follow traffic that a system service carries for the sandboxed process. They also do not follow a process that puts a different token on a thread before creating a socket.